# How to set up a planning agent before a large change with the Claude Agent SDK

A team that wants Claude to produce a plan before a large change, or during code review, can configure a TypeScript agent in four steps.

1. **Choose the model.** The `model` option decides which model runs the session.

2. **Switch to plan mode.** Set the permission mode in the `query()` options:

   ```typescript
   const options = { permissionMode: "plan" };
   ```

   The Python field is `permission_mode`. In `"plan"` mode Claude explores and plans. An allow rule, which normally auto-approves a tool, does not wave through edits made with Claude's file tools: those go to the `canUseTool` approval callback even when a rule matches.

3. **Load project guidance.** Use `settingSources` to bring in CLAUDE.md files at session start. Their content rides along in every request and is prompt-cached, next to the system prompt, which is always present at a small fixed cost. Skills (reusable workflows) also come in through setting sources at session start, but only as short descriptions. The full text of a skill loads when the skill is invoked.

4. **Account for tool definitions.** Core built-in tools, Bash, Read and Edit among them, have their definitions in every request. MCP tools, which connect external services, and the remaining built-in tools load on demand, because tool search defers them by default. In certain tool search configuration cases every schema loads upfront, so check that configuration when the agent connects MCP servers.